Five days into a week-long window, a biotech lab-notebook vendor is still waiting for a customer to explain a flagged conversation. Half the team wants an extension, and the other half wants to file an appeal because the flag looks mistaken.

The flag is a Safety Case from Enterprise Frontier Safeguards (beta), with a response due within 7 calendar days of its `created_at`. A team that needs more time should tell its Anthropic account team before the 7 days end. That doesn't move the closing date: the Safety Case still closes on time.

Disagreement goes through the ordinary response. If the team thinks that the Safety Case is wrong, it responds with `no_violation`, by response file or through the Safety Cases API (in beta, on select platforms). The response can't be changed later, so the team should settle its finding first.